**Q: I saved a key for a Claude Science plugin's site, then ran the analysis on our lab's cluster, and the key wasn't picked up. I assumed a saved key follows me everywhere. Bug?**

That's expected behavior. Claude uses a saved API key for code that runs in the cloud, in your own chats that aren't shared. Code that runs on your own compute, such as a server, lab machine, or cluster that you connect, doesn't get the key.

The same limit applies to code in the new version of projects (beta), which doesn't receive the key either. For Claude to use the key you saved for a Claude Science plugin's site, run the work in the cloud from an unshared chat of your own.